**Q: What's an LCD, and how do I get from finding one to reading its full text and codes?**

An LCD, or Local Coverage Determination, is a regional policy issued by a Medicare Administrative Contractor. The CMS Coverage MCP connector has two tools for them, both listed in the Healthcare MCP Tool Reference for the Prior Authorization Review Skill in Anthropic's anthropics/healthcare repository. To find a policy, `cms_search_lcds` searches LCDs and can filter by state or by contractor. To read one in full, `cms_lcd_details` retrieves the complete details, including the policy text, HCPC codes, ICD-10 codes and related documents. LCDs differ from National Coverage Determinations, which are national-level Medicare policies that apply uniformly across all states.